**Q: I thought only the agent could write to its memory. Can a teammate look over what it has learned, or load material in first?**

Both are possible without any session. Claude Managed Agents (beta) lets you manage memory stores directly through the API, which suits review workflows, corrections to bad memories, and seeding a store before a session ever runs. A memory is one text document addressed by a path, and this Python call pre-loads one:

```python
client.beta.memory_stores.memories.create(
    store.id,
    path="/preferences/formatting.md",
    content="Always use tabs, not spaces.",
)
```

If you set beta headers explicitly, memory store calls use `agent-memory-2026-07-22`, and sending it together with `managed-agents-2026-04-01` returns a `400` error. Amazon Bedrock uses `managed-agents-2026-04-01` for these calls instead.